Filtering a response down to its text and tool calls before saving it is the wrong move in a Claude Fable 5.1 tool loop on the Claude API. The assistant turn returns to the history exactly as received, and thinking blocks stay in it. With the Anthropic Python SDK, one line does this: `messages.append({"role": "assistant", "content": response.content})`. The loop then needs an exit condition, and it stops whenever the model ended for a reason other than calling a tool, which is the test `response.stop_reason != "tool_use"`.